# Questions and answers: naming things in a Claude Cowork plugin

These answers follow Anthropic's create-cowork-plugin skill, which guides users through building plugins for Claude Cowork.

**What may the plugin itself be called?**
The `name` field in the manifest, `.claude-plugin/plugin.json`, must be kebab-case, which means lowercase with hyphens and no spaces or special characters. It is the minimal required field. The skill's template adds `version`, `description` and an `author` object containing a `name`.

**Which version number comes first?**
A new plugin starts at `0.1.0`, in semver format (MAJOR.MINOR.PATCH).

**Are `homepage`, `repository`, `license` and `keywords` mandatory?**
No, all four are optional manifest fields.

**How does a plugin name an external tool when it will be shared outside the company?**
It can refer to the tool by category rather than by product, for example "project tracker" in place of "Jira". Two tilde characters mark the spot as requiring customization:

```
create an issue in ~~project tracker
```

**How does a recipient learn what such a placeholder means?**
Whenever tool categories are used, the skill calls for a `CONNECTORS.md` file at the plugin root. Its template states: "Plugins are tool-agnostic — they describe workflows in terms of categories rather than specific products." It explains that `~~category` is a placeholder for whatever tool the user connects in that category, then gives a table with columns for category, placeholder and options.

**Which placeholders does the template list?**
It lists two. The placeholder `~~chat` covers Slack, Microsoft Teams and Discord, and `~~project tracker` covers Linear, Asana and Jira.